**What makes a mirrored header name invalid in an MCP tool**

Two parameters of one Model Context Protocol tool cannot be mirrored to HTTP headers as `Region` and `region`, because those names differ only in case and uniqueness is checked case-insensitively across the tool's `inputSchema`. An empty string is also forbidden, and so is any control character, CR (`\r`) and LF (`\n`) included. The name has to be a legal HTTP field-name token, which RFC 9110 Section 5.1 defines as `1*tchar`. MCP 2026-07-28 states all of these as mandatory rules for the value of the `x-mcp-header` property.